A file arriving from Slack, Microsoft Teams, Discord or email may never be presented to the organization's AI security server for a verdict. Meeting content, text synced from a connected source like Google Drive, files that Claude moves from a linked computer, and files that Claude fetches or sends through a connector share that gap. What they have in common is that no member uploaded them on claude.ai, and such content isn't checked, or isn't always checked, by Inference hooks file checks (beta for Claude Enterprise).